Who picks the tool, the developer or the model? That question separates the two ways to require a tool call in a Claude API request, even for a prompt that Claude could handle with a direct answer. If the developer names the tool, the `tool_choice` type is `tool`. If the model chooses from the tools on offer, the type is `any`. Together they are called forced tool use. Check the model first, because a request with either type gets a 400 error from Claude Opus 5.6 and 5.5, Claude Sonnet 5.6 and 5.5, Claude Fable 5.2 and 5.1, and Claude Mythos 5.2 and 5.1.